To run explicit diagnostics on audio input, audio output or a camera with the Zoom Probe SDK, a developer has to supply device IDs. Zoom Marketplace credentials, by contrast, are not needed for the SDK's core diagnostics. Both statements come from step 2, on required inputs, of the Probe SDK 5-Minute Preflight Runbook, a file in the partner-built Zoom plugin within Anthropic's knowledge-work-plugins GitHub repository.